# Two Ways to See Video from the Zoom Video SDK for Linux

An app built on the Zoom Video SDK for Linux can show video in its own graphical interface, or it can capture raw frames to a file for later viewing. The Video SDK Linux guide in the partner-built Zoom plugin (anthropics/knowledge-work-plugins) covers both routes.

For display in an interface, the guide compares two GUI frameworks. Qt draws video with QPainter + QImage, handles threading through Qt signals/slots, and runs on Windows, Mac and Linux. GTK draws video with SDL2 + Cairo, handles threading through the Glib main loop, and is focused on Linux. The guide's advice follows those traits. It points to Qt when the goals are a cross-platform app, modern C++ features and better tooling. It points to GTK when the goals are a native Linux look, a lightweight app and GNOME integration.

For viewing after capture, command-line tools take the place of a rendering layer. Captured raw video uses the YUV420P pixel format, and `ffplay` is told both the format and the frame size:

```bash
ffplay -f rawvideo -pixel_format yuv420p -video_size 640x360 output/video/video.yuv
```

The 640x360 value is not fixed, and the guide says to adjust the resolution as needed. To produce an MP4 from the raw YUV file, the guide uses `ffmpeg` at 30 frames per second with `libx264`:

```bash
ffmpeg -f rawvideo -pixel_format yuv420p -video_size 640x360 -framerate 30 -i video.yuv -c:v libx264 output.mp4
```